Players of a text-adventure game can rename their hero at any point. To keep the story consistent, the developer runs a find-and-replace over the whole saved conversation, then sends it back with the next move, including the model's earlier thinking blocks (the `thinking` content blocks from previous responses). On Claude Opus 5.6, some of these requests fail.

The rewrite breaks a history rule of the Messages API for `claude-opus-5-6`: a request that sends thinking blocks back must keep the earlier turns unchanged, and editing them can return a 400 error. The game should resend past turns exactly as they were and put the news in the newest user turn, for example "From here on, the hero is called Mirela." Teams moving from Claude Opus 5.5 should check for this kind of editing before they switch.